**My Claude agent calls tools mid-task. Will a reviewer see those calls in the eval report, or just the final answer and a score?**

If the `report.html` from `/claude-api build-eval` is the full viewer, they see everything. Send them to the Transcripts tab and have them click into each case. It shows the system prompt, every tool call with its result, and the model's response, with the grade and the judge's reasoning alongside. Artifacts such as input images or files the model wrote render on that tab too, once the case's `attachments` slots are filled, so fill them before handing the report over. The lite version of the report works differently: each case row links out to a trace file.